**If one of my tools comes back empty, I figure business-pulse fills in a reasonable estimate. True?**

It doesn't. The business-pulse skill in Anthropic's small-business plugin tells Claude not to invent or estimate numbers: a tool that returned nothing is marked "n/a" explicitly, and a gap is never filled with guesswork. Connector errors aren't shown mid-brief either. Claude logs them in the appendix, so the brief leads with what was delivered. Nor does Claude ask permission before pulling data once the skill has been invoked, since a question like "should I check QuickBooks?" defeats the whole point, according to the skill.